**Will `BudgetTokens` be ignored on newer models, or will the call fail?**

*Our Go service sets `BudgetTokens` on every Claude API request. I figured that a newer model would just skip it, so I could clean it up later.*

It fails. On Claude 4.7 and later models, the Claude API responds to a manual thinking budget with a 400 error, so the cleanup has to happen together with the upgrade. The field is `budget_tokens` in the API, `BudgetTokens` in the Go and C# SDKs, and `budgetTokens` in the Java and PHP SDKs.

That budget belongs to extended thinking, where you fix the allowance yourself. Requests to Claude 4.7 and later must move to adaptive thinking: set `Thinking` to `{type: "adaptive"}` with no budget, and control depth in Go with `OutputConfig.Effort`.